# Decision Guide: Choosing a Narrow Zoom Dashboard Scope

Zoom's classic OAuth scopes offer two broad Dashboard permissions, `dashboard:read:admin` and `dashboard:master`, and six narrower admin read scopes: `dashboard_crc:read:admin`, `dashboard_home:read:admin`, `dashboard_im:read:admin`, `dashboard_meetings:read:admin`, `dashboard_webinars:read:admin` and `dashboard_zr:read:admin`. The partner-built Zoom plugin for Claude, in anthropics/knowledge-work-plugins, lists the APIs associated with each. This guide covers the four narrow scopes other than the meetings and webinars ones.

**For CRC port figures,** the match is `dashboard_crc:read:admin`. It views all users' usage statistics of CRC, and its only API is Get CRC port usage.

**For team chat figures,** the match is `dashboard_im:read:admin`. It views all users' usage statistics of team chat messages and message types through one API, Get chat metrics.

**For a list of Zoom Rooms or the details of a room,** choose `dashboard_zr:read:admin`, which views all users' Zoom Room usage statistics and information. Its three APIs are List Zoom Rooms, Get Zoom Rooms details and Get top 25 issues of Zoom Rooms.

**For an overview of Meetings and Zoom Rooms usage,** choose `dashboard_home:read:admin`. Seven APIs belong to it: Get issues of Zoom Rooms, Get top 25 Zoom Rooms with issues, List client meeting satisfaction, List Zoom meetings client feedback, Get zoom meetings client feedback, Get meeting quality scores and List the client versions.

Two similar names fall under different narrow scopes. Get top 25 issues of Zoom Rooms is listed under `dashboard_zr:read:admin`, while Get top 25 Zoom Rooms with issues is listed under `dashboard_home:read:admin`.